**Getting a new access token without a refresh token**

A recipe app for catering companies needs a fresh access token for one caterer. The caterer's Claude organization is still connected but never approved the `offline_access` scope, so there is no refresh token. The developer's habit is to disconnect and start over.

Claude Platform OAuth Linked billing (beta) has a simpler path for an active connection with no refresh token. Leave it linked and send the customer to approve again, requesting the same `scope` as before. That gives the app a new access token. Unlinking would needlessly stop new requests that bill the caterer until the new approval's code is exchanged.

A leak changes the order. If the old access token was pasted into a public ticket, a new approval doesn't revoke it. Unlink the caterer first, which makes the connection's OAuth tokens stop working, and then request approval.